**Q: YAML isn't my thing. Can Claude just write the approvals policy for my repo instead of me doing it by hand?**

Yes. At the Claude Code prompt in your repository, type `/claude-approvals` followed by what you want, and Claude writes or changes the Claude Approvals policy file for you. That file, `.claude/approvals.yml`, sets who has to approve a GitHub pull request. For example:

```
/claude-approvals write a policy that asks for two people on each change
```

The same command works for changing a policy you already have. It has two requirements: Claude Code v2.1.331 or later, and feature-flag fetching. On an older version, update Claude Code first, or copy one of the two starter policies by hand.